"How will we know it's good?" a city parks manager asks about a tool that has Claude sort resident complaints into maintenance categories. The developer has a working prompt but no answer. Quality has so far been judged by skimming a few results over coffee, and she wants Anthropic's advice on doing it properly.

The page to open in Anthropic's documentation is titled "Define success criteria and build evaluations." It offers tips and guidance for the work that comes ahead of prompt engineering, and Anthropic directs developers there when that foundation is not yet established.

The timing matters because Anthropic's prompt engineering guide takes three things for granted: clearly defined success criteria, ways to test empirically against them, and a first draft prompt. The parks developer holds only the draft, so she reads that page and sets up criteria and tests before she touches the wording again.